**Initial checks in the Prior Auth Review sample skill**

The Prior Auth Review sample skill for Claude performs several initial checks after digesting the documentation in a prior authorization request packet. These checks include:

- NPI Physician Registry
- ICD-10 Lookup
- CMS Coverage Database
- CPT Codes

Every one of them is an initial check that a human reviewer is meant to verify.